Headroom on the Claude API can be judged by comparing the hourly maximum tokens per minute with the current per-minute rate limit for a given limit, for example a single model's. The comparison also exposes peak use and suggests what limits to ask for. The Claude Console draws it at platform.claude.com/spending/api-usage, the Usage page, which has token and request charts as well. Uncached input tokens appear in **Rate Limit - Input Tokens**, and output tokens in **Rate Limit - Output Tokens**.